**Getting raw meeting data without being host or co-host**

A Windows application that wants raw data from a Zoom meeting but is neither host nor co-host still has two routes. One is recording permission granted by the host. The other is a recording token, which the Zoom Meeting SDK calls `app_privilege_token`. Together with host status and co-host status, these make up the four alternatives given in the Windows Meeting SDK reference of the Zoom plugin, a partner-built Claude plugin in Anthropic's knowledge-work-plugins repository. Only one of the four is required.